`Ttl` is an optional property of `CacheControlEphemeral`, the prompt caching marker in the Claude API C# SDK. It sets the time to live of the cached content and takes one of two values: `Ttl.Ttl1h` for one hour or `Ttl.Ttl5m` for five minutes. The short form is `new() { Ttl = Ttl.Ttl1h }`.

```csharp
CacheControl = new CacheControlEphemeral { Ttl = Ttl.Ttl1h },
```